**Q: I inherited a Claude API workspace whose data residency settings already show US only, and nobody on the team set that. Should I be adding `inference_geo` to our calls to keep it that way?**

**A:** If your organization had used the legacy opt-out from global routing (US only), those settings came from an automatic migration. The workspace was given `allowed_inference_geos: ["us"]`, which limits the geos it can use, and `default_inference_geo: "us"`, the fallback when a request omits `inference_geo`.

You don't need to change code or take any other action. All API requests made with that workspace's keys continue to run on US-based infrastructure. Pricing for legacy models is unaffected by the migration. On Claude 4.6 and later models, US-only inference is priced at 1.1x the standard rate.